**Effort as a dial on adaptive thinking**

Adaptive thinking leaves it to Claude to determine when to think and how much, and it is the default on Claude Sonnet 5.5. The Claude API's `effort` parameter influences those choices. Set higher, it makes Claude quicker to think and lengthier when it does. Set lower, it allows Claude to omit thinking completely on simpler problems. Both frequency and depth respond to the level, and where adaptive thinking is available, effort is the recommended way to control thinking depth.